**Spotting outdated runners and finding IDs in self-hosted setups**

When some runners in a self-hosted environment are too old for a model, an admin sees a warning in that environment's admin details stating which model is affected and the minimum Claude Code version. Users in a session on such an environment can look up the names and IDs of the environment and machine, and copy each ID with a button, by running `/status`. Both additions came to Claude Code on the web in release 2.1.334.